**I'm new to Claude Code and tried to report a problem with `/feedback`, but it just saved a file on my laptop. We use a company LLM gateway. Did my report go anywhere?**

No, it stayed on your machine. In a session where `ANTHROPIC_BASE_URL` points at a gateway, neither `ANTHROPIC_AUTH_TOKEN` nor a key lacking the Anthropic API key format counts as an Anthropic credential. With no Anthropic credential available, Claude Code doesn't send the report and stores it as a local archive under `~/.claude/feedback-bundles/`.

Delivering it is a manual step. Find the file in that directory, then either pass it to your Anthropic account representative or include it as an attachment on a support request.